A list of the access programs in use across a company's organizations is worth sending to Anthropic support or to the company's Anthropic account team when applying. The reason is that certain Anthropic access programs are incompatible with the one being requested. Participation in the Cyber Verification Program is not such a conflict, as it can be held alongside Enterprise Frontier Safeguards (EFS), the beta program that this check is for.